Control over how small a citable piece can be matters when the material is a checklist, an interview transcript or text with unusual formatting. In the Claude API citations feature, plain text and PDF documents are split into sentences automatically. One type skips that step: the API keeps the blocks exactly as the developer divided them and adds no chunking of its own. Citations then name blocks by position, with the first block at index 0. That type, the one to choose for finer-grained citations, is called custom content.